To reduce process spawning overhead, Claude Code 2.1.85 gave hooks a way to filter when they run. The condition reuses a notation Claude Code already has, its permission rule syntax, so a pattern such as `Bash(git *)` can serve as the filter. That pattern goes in the hook's conditional field, which is named `if`.